A database administrator sees Claude Code ask permission to run a command. She wants to refuse, but also to explain that the staging server is the right target, so that her answer carries the reason with it.

`Tab` lets her do that. On most permission prompts, with **Yes** or **No** focused, pressing `Tab` opens a comment field on that option. She focuses **No**, presses `Tab`, and types her note. A second press of `Tab` closes the field. The same works on **Yes** when she wants to approve with a remark. It applies to most permission prompts, not all of them.

In the prompt input the key has a different job: while autocomplete suggestions are showing, `Tab` accepts the selected one.